**Q: Our team keeps hitting the usage cap on Claude halfway through the day. Is there any way to keep going instead of getting locked out?**

Yes, if your organization is on a Team plan or a seat-based Enterprise plan. The feature is called usage credits. It lets members on Standard and Premium seats continue working in Claude, Claude Cowork and Claude Code after they use up the allowance included with their seat, so they aren't blocked at the limit.

You can't switch it on yourself as an ordinary member. Enabling and purchasing usage credits is reserved for the organization's Owners and Primary Owners, so ask one of them to set it up.